**Q: I'm new to pharma research and need labels, patent status and shortage info for a few medicines. Am I right that the Arca Life Sciences plugin handles all three?**

Yes, its Claude marketplace listing covers all three. For labeling, Arca Life Sciences (Arca FDA, Trials & PubMed) lists drug labels, package inserts, prescribing information, boxed warnings and DailyMed. Patents and exclusivity appear alongside the Orange Book, the Purple Book, biosimilars and generic drugs. Drug shortages are listed too. Beyond those, it names the NDC directory and NDC lookup, product-specific guidance, postmarketing requirements and published evidence on drug interactions. The plugin searches records Arca mirrors, not every database completely, and its output is research material, not medical advice.